**Where `allowed_domains` and `blocked_domains` go, by product**

`allowed_domains` and `blocked_domains` control which sites Claude's `web_search` and `web_fetch` tools can reach, and both the Messages API and Claude Managed Agents accept them. Placement depends on the product:

- **Messages API:** the field goes on the `web_search` or `web_fetch` tool in the request.
- **Managed Agents** (beta header `managed-agents-2026-04-01`): the field goes on the agent toolset, and each list holds at most 64 domains.

The names are identical in the two products, so the location is the detail to check.